**Security-guidance plugin in a folder without git**

*Question:* I'm new to Claude Code and was experimenting in a scratch folder that I never turned into a repo. I figured the security-guidance plugin reviews whatever Claude writes, wherever it writes it. Is that wrong?

*Answer:* Partly. Two of the plugin's three layers depend on git. The end-of-turn review looks at the diff when Claude finishes a turn, and the commit review runs on `git commit` and `git push`. Both compare against git state, so both skip silently when the working directory is not a git repository.

The third layer, the per-edit pattern check, works anywhere, so your scratch folder still had that coverage. To get the other two reviews from the security-guidance plugin, run Claude Code in a directory that is a git repository.